**Enable Claude Tag in Slack** is a switch at `claude.ai/admin-settings/claude-tag`. While it is off, people who expect Claude to respond in Slack get the message "Claude Tag has been turned off for your Claude organization…" instead. The role that turns the switch on is an Owner of the Claude organization.